**Approving a Modernization Brief: a guide for the approver**

This guide is for the person who reviews `MODERNIZATION_BRIEF.md`, the phased plan that the `/code-modernization:modernize-brief` command of the code-modernization plugin for Claude Code writes for a legacy system.

*Have you worked through the open questions?* Turn to section 7, Open Questions. Whatever needs a human decision before Phase 1 is listed there, one checkbox per item, and you are the one who ticks them.

*How much of the plan are you ready to approve?* Section 8 holds the Approval Block:

```
Approved by: ________________  Date: __________
Approval covers: Phase 1 only | Full plan
```

There is a blank for who approved and a blank for the date, then a choice between "Phase 1 only" and "Full plan". When weighing the two, note that the command treats Phase 1 as a pilot and the brief as a hypothesis: what the pilot surfaces is expected to revise the brief, and regenerating it afterwards is the normal path.

*Is staying silent enough?* It is not. The command instructs Claude to summarize the brief and halt, in plan mode where the session supports that, and to write nothing more until you approve explicitly. In the command's words, "no objection" is not approval.

*Do you want a criterion changed?* Edit the file. An edited entry or exit criterion is honored by the build commands, while a chat message is not.

*What follows your approval?* The command named for Phase 1 in the brief runs next.